An organization that wants to see what its AI agents are doing should, Anthropic recommends, route every action they take into its SIEM (the security information and event management system that gathers security events) and handle unusual agent behavior as insider risk. John Lopus and Liam Plambeck were to cover this advice in the webinar that Anthropic titled "How Anthropic secures its agents."